A Messages API response body with no drop report is expected from Claude when the request lacked one particular beta header; any thinking blocks removed from the replayed history then vanish silently. To get the report, which is the `input_transformations` field sitting next to `usage`, include the header on the request. Thinking-capable models then return the field every time, even when there is nothing to list. The header to add is `anthropic-beta: thinking-binding-controls-2026-08-01`.

```json
"input_transformations": []
```